**Trying to publish a Linked billing app, and there's no TXT record to copy, only a message. Did something fail to load?**

The **Prove your domain** dialog box in the Claude Console sometimes displays a message in place of a DNS record, so read what it says. One example is a notice that your organization already has 20 domain names, and other messages are possible.

The message blocks the step: you can't continue until the issue it describes is resolved. For help with it, contact Anthropic support at https://support.claude.com/en/articles/9015913-how-to-get-support. Linked billing is part of Claude Platform OAuth, which is a beta service.